# Decision guide: recovery behavior of poll, push and webhook in MCP Events

The MCP Events extension (SEP-3415, created 2026-10-05) offers three delivery modes, advertised per event type, and none is mandatory. These questions help a client developer compare how the modes behave after an interruption.

**Does the mode decide whether events can be lost?** It does not. At-least-once delivery holds for poll, push and webhook alike, under two conditions: a durable upstream backs the cursor (the opaque stream position), and the client replays from its last known cursor after reconnecting or restarting. An emit-only event type is at-most-once across server restarts, since the in-memory buffer and its cursors disappear. Exactly-once processing needs the application to deduplicate by `eventId`.

**Is request/response simplest for the client?** Poll mode uses `events/poll`. Skipped events show up inside an ordinary result, `{events:[], cursor:<fresh>, truncated:true, hasMore, nextPollMs}`. A gap is never raised as a JSON-RPC error, so the result handler has to check the flag.

**Can the client hold a long-lived request open?** Push mode uses `events/stream`. The server reports skipped events with `notifications/events/active {cursor:<fresh>, truncated:true, _meta.subscriptionId}`, at the start and again mid-stream should a gap occur. The same stream keeps delivering afterwards.

**Can the client expose an `https` callback URL?** Webhook mode uses `events/subscribe`, and the server POSTs signed events to the URL. Deliveries may arrive out of order, but cursor storage needs no special handling for that. Every payload holds a safe-watermark cursor that the receiver can persist regardless of which delivery came first.